The Telemetry row of `/status` in Claude Code was reworded in version 2.1.335 (December 3, 2026). It says what the session is set to send to your organization's collector. The reason for the change was that the row can't tell whether the data arrived, so it describes the session's configuration and does not confirm delivery.

```
/status
```